Waiting for the agent's answer before sending more input is unnecessary in Claude Managed Agents (beta). Extra user events line up on the server and are processed in order, a behavior known as message queuing. The freedom has limits. A session paused at its budget (`budget_reached`) rejects a `user.message` with a 400. So does a session with a call pending on the client (`stop_reason: requires_action`), unless it uses async tools, in which case the message is usually accepted.